If you authenticate Claude Code with an Anthropic API key, your provider for feature availability is the Anthropic Console. The same holds when you sign in to a Console account and use no API key. Logging in with a claude.ai account puts you in a separate category: on any of five plans (Pro, Max, Ultra, Team, or Enterprise), that sign-in counts as a Claude subscription.